**Q:** Need to drop `web_fetch` from my Claude Managed Agents agent but keep everything else. Do I have to list the other seven tools by hand?

**A:** No listing needed. All tools in `agent_toolset_20260401`, the built-in toolset of Claude Managed Agents (beta), are on by default, so you only name the one to disable. Give it an entry in `configs` with `enabled` set to false. In the Python SDK:

```python
agent = client.beta.agents.create(
    name="Coding Assistant",
    model="claude-opus-5-6",
    tools=[
        {
            "type": "agent_toolset_20260401",
            "configs": [
                {"name": "web_fetch", "enabled": False},
            ],
        },
    ],
)
```

To disable another tool as well, add a second entry, such as `{"name": "web_search", "enabled": False}`.